**We rebranded a team and I'd like to rename its plugin marketplace. Also, how do I tell from the object whether it's backed by GitHub?**

Renaming isn't possible, because a marketplace's `name` is fixed for its lifetime. For the second question, read `source`, which is `manual`, `github`, `gitlab` or `public_git`. Here are the identifying fields of a marketplace in the Claude Enterprise Plugins API:

```json
{
  "type": "plugin_marketplace",
  "id": "marketplace_01VbNcMxZaSdFgHjKlQwErTy",
  "name": "engineering-tools",
  "owner": { "type": "organization" },
  "source": "github"
}
```

The `type` is `plugin_marketplace`, and the `id` starts with `marketplace_`. The `owner` field has the same shape as the owner on a plugin, so one parser can handle both.